Claude 3 Opus, one of the two Claude models Perplexity offered its paid users, outperformed its peers on most of the common evaluation benchmarks for AI systems, according to Anthropic's customer story about Perplexity. The same story said Claude 3 Opus was 2x more accurate than Claude 2.1. Perplexity is a conversational answer engine that combines large language models with internet information.